`https://api.anthropic.com` cannot be registered, in most Microsoft Entra tenants, as the identifier URI of the app registration that represents the Claude API audience. Entra limits `https://` identifier URIs to domains that the tenant itself has verified. When setting up Workload Identity Federation for Azure workloads, use `api://<APP_ID>` instead, replacing `<APP_ID>` with the registration's client ID. Entra accepts that format everywhere.